**Q: I remember `Failed to connect` in Claude Code being useless: just two words, no reason. Do I still have to guess why my MCP server won't connect?**

That was the behavior before v2.1.219, when `Failed to connect` showed only the bare status. From Claude Code v2.1.219 on, the failure detail is the first thing to read. Run either command from your shell:

```bash
claude mcp list
claude mcp get <name>
```

Both show the HTTP status or error code, along with any error text that the MCP server sent back. That text often states the problem outright, for example a missing header or a rejected token. On a version older than v2.1.219, you need to test the server yourself, using curl for an HTTP server or the configured command for a local stdio server.